**Q: User profile calls fail for us on Claude Models on Google Cloud (Anthropic managed), and differently per language. Which SDK versions are broken?**

Older clients fail in three ways. These send the calls to the workspace URL:

- Python before 2.3.0
- TypeScript `@anthropic-ai/google-cloud-sdk` before 1.1.1
- Java before 3.3.0
- C# `Anthropic.GoogleCloud` before 1.0.1
- PHP before 1.3.0

Go before 2.3.0 has only `client.Beta.UserProfiles`. Ruby before 2.3.0 raises `NotImplementedError`.

The fix is to upgrade to the latest SDK client or to call the organization-level base URL. Either route gives you create, retrieve, list and update. An upgrade isn't a promise of delete, which the docs don't list for this platform.